The sample good questions in the mcp-builder skill's MCP Server Evaluation Guide (Anthropic's anthropics/skills repository) show ways to make an evaluation hard. One describes a project as the "initiative focused on improving customer onboarding" instead of naming it. Another needs multiple searches for archived repositories and a comparison of forks before looking up the language. A third, about critical bugs reported in January 2024, requires filtering by date, priority and status, grouping by assignee, calculating resolution rates, reading timestamps to determine 48-hour windows, and paging through potentially many bugs.